A chip-testing lab reaches its bench-booking tools from Claude through one Kubernetes cluster left at default settings. An engineer has two idle servers and would like both to join as backups.

The arithmetic rules that out as it stands. An MCP (Model Context Protocol) tunnel in Claude Enterprise runs at most three tunnel clients across all installs of the tunnel stack, counting one for each Helm pod or Docker Compose host. The Helm value `gateway.replicaCount` is 2 by default, so the cluster already accounts for two. An added Docker Compose host runs one tunnel client, and two hosts would bring the total to four.

The engineer can add a single host, for a total of three. The alternative is to lower `gateway.replicaCount` to 1, apply that change in the existing cluster, and then add both hosts.